**Design note: where context reduction happens in an agent on Sonnet 5.5**

Our agent calls Sonnet 5.5 through the Claude API, and its sessions grow long enough that the context has to shrink. The question is whether our client shrinks it or the API does.

Sonnet 5.5 and later have preserved thinking, along with Opus 5.5 and later, Claude Haiku 5.5, Claude Fable 5.1 and 5.2, and Claude Mythos 5.1 and 5.2. For all of them, the harness should be append-only. When we send a transcript with `thinking` blocks back, the API rebuilds a record of the conversation from our request and demands that it agree with the record in each block's `signature`. As long as we leave previously sent content untouched, the check is invisible to us.

**Client-side options.** We considered cutting off the oldest messages, compacting history ourselves, trimming old tool results, and discarding media over a size cap. All four rewrite earlier turns, so all four break the thinking that follows the changed point.

**Server-side options.** The comparison uses the conversation as our client sent it. The API's own threshold compaction and context editing therefore never register as edits. Compaction done by our code does, because it changes what we send.

**Effect on caching.** Most edits that invalidate thinking also restart the prompt cache. Removing client-side rewrites should usually raise our cache-hit numbers as well. The two disciplines are very nearly the same: had we already been append-only for prompt caching, preserved thinking would cost us nothing extra.

**Decision.** The client appends to the history and resends it unchanged. Context reduction is left to server-side threshold compaction and context editing.